Late in the afternoon, a café owner writes to Sam's heating and cooling company: "our unit failed and we open tomorrow." The café is smaller than Sam's usual customer and only a marginal fit. His office manager isn't sure it deserves his attention tonight.

The speed-to-lead skill in Anthropic's Small Business plugin has a sorting rule for this: "Urgency beats fit for routing." A marginal-fit inquiry carrying that message is sorted as Hot, the bucket that is routed to a human now. The skill separates two questions: "Fit determines what to say; urgency determines how fast a human sees it." Claude is therefore told to get the café's message in front of a person right away because of the failure and the deadline, while the marginal fit shapes only the content of the answer.